An esports league's developer is writing a thin wrapper around the calls that manage its match-recap instruction folders on the Claude API. An old internal wiki lists a different return type for every call, and she wonders how many converters she needs.

The wiki describes the Skills API under the `skills-2025-10-02` beta header, which has one response type per operation, including `CreateSkillResponse` and `GetSkillResponse`. The API is out of beta, and requests without the header use just four types: `Skill`, `SkillVersion`, `DeletedSkill` and `DeletedSkillVersion`.

A new wrapper that omits the header therefore needs four converters at most. Older league code that still sends the header continues to work and continues to get the beta shapes, so it keeps the per-operation types until it migrates.